The `input_schema` of `save_note`, the tool in the Claude Cookbook's Python recipe on Pydantic and Claude tool use (April 12, 2024), tells Claude which arguments the tool accepts. It defines a `note` string, a nested `author` object, a `priority` integer and an `is_public` boolean. At the top level only `note` and `author` are required. Descriptions are omitted below.

```python
input_schema = {
    "type": "object",
    "properties": {
        "note": {"type": "string"},
        "author": {
            "type": "object",
            "properties": {
                "name": {"type": "string"},
                "email": {"type": "string", "format": "email"},
            },
            "required": ["name", "email"],
        },
        "priority": {"type": "integer", "minimum": 1, "maximum": 5, "default": 3},
        "is_public": {"type": "boolean", "default": False},
    },
    "required": ["note", "author"],
}
```